A signed Business Associate Agreement (BAA) with Anthropic does not let an organization that processes protected health information (PHI) gain EFS on Claude Platform by accepting the terms. That route is open only to organizations that process no PHI. The beta feature in question, Enterprise Frontier Safeguards (EFS), falls outside BAA coverage and isn't HIPAA-eligible, so PHI has to stay out of any workspace where it is on.